**Q: I've shipped plenty of Zoom integrations, but I'd like a short list for reviewing a major SDK version jump. What tends to need checking?**

The SDK Upgrade Guide in the partner-built Zoom plugin, in Anthropic's knowledge-work-plugins repository, has a breaking-changes checklist for major version upgrades, the level that may contain breaking changes. It asks six questions:

- Did the initialization flow change?
- Did the authentication method change?
- Did event names or signatures change?
- Did the required permissions change?
- Did the minimum platform version change?
- Are new headers, such as COOP/COEP, required?

The guide's v3.x examples illustrate the first two: Meeting SDK Web 3.x must call `client.init()` before joining, and `client.join()` takes a server-generated `signature` in place of `sdkSecret`.